**Terminal exercise: sizing a file for Claude with the `ant` CLI**

This exercise counts a file's tokens from the shell, without writing Python or TypeScript. A token is a piece of text as a model's tokenizer divides it. The Claude API provides accurate counts for Claude models through its `count_tokens` endpoint, `POST /v1/messages/count_tokens`, and the `ant` CLI offers token counting as `ant messages count-tokens`.

**Part 1: take a reading.** From the directory that holds `CLAUDE.md`, run:

```sh
ant messages count-tokens --model claude-opus-5-6 \
  --message '{role: user, content: "@./CLAUDE.md"}' \
  --transform input_tokens -r
```

The `--message` value is a user message whose content points at the file with `@./CLAUDE.md`. The last line names `input_tokens`, the field that carries the count. Write the number down.

**Part 2: check the model flag.** Compare the `--model` value with the model ID that your application uses for inference, meaning the requests that generate responses. The two should match, since each count is specific to a model. The command above suits an application that runs on `claude-opus-5-6`.

**Part 3: edit and compare.** Add a paragraph to `CLAUDE.md`, save it, and repeat the command unchanged. The second run counts the whole edited file. It does not report a change, because the endpoint is stateless and keeps nothing from the first run. Subtract the Part 1 number from the new number to get the token difference between the two versions.